# Five mistaken assumptions about Claude's memory tool

The memory tool, available on all Claude 4 and later models, lets Claude keep files under `/memories` that persist between conversations. These five assumptions lead developers astray on a first integration.

**"I need to describe the tool's inputs."** Anthropic provides the tool, so there is no input schema to write. One entry in the request's `tools` list is the complete configuration, and its `name` must be `memory`:

```json
{"type": "memory_20250818", "name": "memory"}
```

**"Once the entry is in the request, memory works."** The entry is step one of two. The tool is client-side: Claude asks for file operations and your application performs them. Step two is a handler that covers every memory command and rejects any path outside `/memories`, which protects against path traversal.

**"The SDK classes start with `Beta`, so a beta header is required."** The SDKs keep their memory helpers and tool runner in the beta namespace, but the memory tool itself works without a beta header.

**"My handler has to reproduce the documented strings exactly."** The specified behaviors and return strings are recommendations. Claude reads whatever text arrives in the `tool_result` block, the block in which your application answers a tool call, so different wording is allowed when your application needs it. Skipping a command is not allowed: the handler still has to handle each one.

**"Viewing an empty memory directory should fail."** The first `view` of `/memories` on a store with nothing in it is a normal call. `BetaLocalFilesystemMemoryTool`, the ready-made implementation in the Python and TypeScript SDKs, replies with the directory-list header and one size-and-path line describing the empty directory.